**Stable or Core: where a Beta MCP extension is headed**

Implementers trying a Beta Model Context Protocol (MCP) extension often get an early hint about its future, because the Beta SEP SHOULD name either Stable or promotion into the core specification. That hint binds no one. The Extension Maintainers are allowed to revise it while Beta lasts, and they SHOULD announce a revision the way they would a breaking change. The outcome is settled only by the SEP that ends Beta. SEP-3392, created 2026-09-25, calls the hint the intended destination.